In Rafael's web console for a bookkeeping agent, blocked actions look like ordinary failures, because he only notices them through tool results flagged `is_error`. He wants a "not allowed" badge the moment a call is refused, plus an accurate count at the end.

The TypeScript Agent SDK covers the first need with `SDKPermissionDeniedMessage` (`type: "system"`, `subtype: "permission_denied"`). This stream event is emitted when the permission system denies a tool call without an interactive prompt, ahead of the `is_error` tool result.

```typescript
// inside the loop over query() messages
if (message.type === "system" && message.subtype === "permission_denied") {
  console.log(`Denied: ${message.tool_name}`);
}
```

The count needs a different place. The event is best-effort, and Claude Code occasionally records a denial without emitting it. The authoritative record is `permission_denials` on the result message, so Rafael's totals should come from there.